**Q: We generated brand guidelines last quarter with the Brand Voice plugin. I assume that re-running the generate command wipes out the old file, so I need to back it up by hand?**

The command already accounts for that. In Tribe AI's Brand Voice plugin for Claude Cowork, `/brand-voice:generate-guidelines` tells Claude to archive any existing guidelines file first and then save the new version. The destination is this path inside the working folder that you selected for the session:

```
.claude/brand-voice-guidelines.md
```

On your re-run, last quarter's file at that path is to be archived before the new guidelines are written there. Saving depends on having a working folder selected. Without one, the guidelines exist only in the conversation and won't persist to future sessions.